After reading several descriptions of how a background worker can log in to a Model Context Protocol (MCP) server without a browser, Kenji still wants working code to study. He maintains an event-driven worker for a ticketing system and has been piecing the token exchange together from guesswork.

What Kenji is building is support for the MCP OAuth Client Credentials extension (`io.modelcontextprotocol/oauth-client-credentials`), in which a client proves its identity directly to the authorization server and receives an access token. Source code and reference implementations for it live in the `ext-auth` repository at https://github.com/modelcontextprotocol/ext-auth. The same repository holds the extension's full specification, so he can compare code against requirements in one place.

If he only needs to connect, the official MCP SDKs for TypeScript and Python already include client credentials support and handle token acquisition and refresh automatically.